A dashboard for a data-cleaning agent prints each `agent.message` event as a progress note. During long jobs the panel stays blank, and analysts think that the agent has hung.

The session is a Claude Managed Agents session created with async tools, which let the agent answer messages while calls run. Its reply might wait until a script gives output. Text in a response that also starts a script or waits for one might have no `agent.message` event at all.

To make a report more likely while scripts are open, send a message asking for one. In Python:

```python
client.beta.sessions.events.send(session.id, events=[{
    "type": "user.message",
    "content": [{"type": "text", "text": "Please report your progress so far."}],
}])
```

This raises the odds of an update without guaranteeing one, so the dashboard should tolerate silence.